A university registrar's office books thousands of advising calls each term. Staff want new advisers set up and their calls scheduled automatically, and they want records that stay current as calls change.

Five guides in the use-case index of the `zoom-general` skill, from the partner-built Zoom plugin for Claude in anthropics/knowledge-work-plugins, cover this ground. "Meeting Automation" creates, updates, and manages meetings programmatically. "User and Meeting Creation" provisions users and schedules meetings in one flow, suited to onboarding an adviser. To keep records fresh, "Meeting Details with Events" combines REST retrieval with webhook event streams, and "Retrieve Meeting and Subscribe Events" joins a REST meeting fetch with event subscriptions. For the office's scale, "High-Volume Meeting Platform" (`use-cases/high-volume-meeting-platform.md`) builds distributed meeting creation and event processing with concrete fallback patterns.